Inference hooks act inline on Claude Platform. Your organization's AI security server receives each governed prompt before inference and can deny it in real time. The Compliance API covers the other side of the timeline: it retrieves records after the fact, and it returns richer data, such as organization settings and full non-text files.